**Comparison: building a site and building an app feature with the Wix plugin for Claude**

The marketplace listing "Wix: AI website builder & custom domains" describes two ways of using the same Claude plugin. They start from different requests and end in different places.

| | Building a website | Developing a Wix CLI app |
|---|---|---|
| The request | The user asks Wix for the site they want and the functionality it needs. | The developer asks Claude to build features for the app. |
| What happens next | The listing says a complete, business-ready site is generated in minutes. | The orchestrator skill, which coordinates the work, activates automatically. |
| What else is covered | A domain can be bought in the chat, and a custom domain can be connected to the site. | Extension registration, TypeScript validation and build checks are handled automatically. |
| Afterward | The site can be edited with the user's AI agent or in the Wix Harmony editor. | Any remaining manual steps are surfaced at the end of each task. |

On the website side, editing is optional and has two routes. The user can keep working through their AI agent, or open the Wix Harmony editor, which the listing says offers more AI tools along with drag and drop. The listing also says that the site and its domain are managed in one place.

On the development side, the automation does not always finish the whole job. Some steps, such as enabling capabilities in the Wix dashboard, are manual, and the plugin reports them to the developer when each task finishes.